The agent behind a language-learning app corrects typos in lesson files every week. Its branches show up on GitHub, yet nobody is ever asked to review them, so a developer has been opening each pull request by hand.

In Claude Managed Agents, the repository reached the agent through a `github_repository` mount, and such a mount is filesystem-only. It gives the agent files to work on but no way to create a pull request. That last step needs the GitHub MCP server declared in the agent config as well.

With both in place, the work runs in three steps:

1. The agent edits the lesson files inside the mount.
2. It pushes the branch using the `bash` tool.
3. It opens the pull request by calling the GitHub MCP server's `create_pull_request` tool.

The GitHub MCP server needs its own credential, collected at session setup.